Retryable failures, in the Claude API's OpenTelemetry span export, include more than the HTTP responses `408`, `429` and `5xx`. The list also has a timeout, an invalid address, a connection failure, a TLS failure and a DNS failure. After any of these, the API attempts the delivery to the OTLP endpoint again at a later time, up to a limited number of attempts. A failure outside this list gets no retry.